For months, a genomics researcher's database lookups worked with the access key she had stored. This morning the site turns the request down, although she changed nothing on her side.

In Claude Science (beta, paid Claude plans), API keys for listed sites are saved under **Settings > Capabilities > Credentials**. When a site doesn't accept a saved key, there are two likely causes. The key may have expired, or it may not allow what Claude asked the site to do. The second cause can apply even when the key is still valid.

The remedy in both cases is to select **Replace key** and paste a new key. The new key goes into that field and never into a chat message.